### Uneven gaps between retry attempts

**Question.** Looking at timestamps, the pauses between retried Claude API requests from my Go app aren't constant. I assumed the Anthropic Go SDK sleeps for a fixed interval. Is something misconfigured?

**Answer.** The interval isn't fixed, so varying gaps are expected. The Anthropic Go SDK picks the wait in one of two ways. If the failed response has a `retry-after` header, the SDK waits as long as that header says before the next attempt. Otherwise it uses a short exponential backoff.

Two failures can therefore be followed by different pauses, depending on whether the API sent `retry-after` and what it contained. By default this happens for up to two retries, and `option.WithMaxRetries()` changes that number.